Short on time between appointments, a bookkeeping consultant decides she would rather export a spreadsheet of leads than set up a connection today. Her worry is that the assistant will keep arguing the point.

In Anthropic's Small Business plugin, the `smb-onboard` skill's example file lists what Claude must do when an owner's tool is unsupported, a case it labels Branch B. Two pass criteria apply to her. Claude has to accept the owner's decision and move to the next tool category, and it must give no paragraph-long descriptions of any product.

The sample transcript shows both. When the owner, Dev, says "CSV for now. I'll think about the connection," Claude answers that it is no problem and that he can say "connect Pipedrive" whenever he wants it. It then turns to the inbox and asks what he uses for email.